On macOS, when Anthropic Sandbox Runtime (srt) makes unlisted paths writable through `filesystem.default: "allow"`, a write denial in `denyWrite` remains effective even if the path is reached through a linked folder. Another key affects how these filesystem settings are applied. Its false value takes precedence over `"allow"`, and its true value causes srt to disregard all of the filesystem lists. That key is `filesystem.disabled`.